How long must a worker agent hold on to its context? Anthropic's April 10, 2026 post on coordination patterns uses that question to choose between two designs. A code review check runs its analysis, generates a report and returns, so short-lived subagents under an orchestrator are enough. A worker migrating one service of a codebase builds familiarity with its dependency graph, test patterns and deployment configuration over many steps. Work like that, or any need to carry state between invocations, points away from orchestrator-subagent and toward agent teams.